Ingrid, a bookkeeper, has reached the final step of leaving her old Claude account for one under a different email address. She opens Settings > Account expecting a button that removes the account, but in its place she sees the words "Contact support." She reloads the page and searches other menus without luck.

When Claude shows "Contact support" instead of a "Delete account" button, the deletion goes through the Support team. Ingrid needs to reach out to Support and request assistance with deleting the account. The usual cautions still hold: deleting a Claude account is permanent and ends access to saved chats, so she should export any data she wants to keep first. Cancelling a Pro or Max subscription and unlinking her phone number also come before deletion.